`CLAUDE_CODE_CLIENT_CERT` and `CLAUDE_CODE_CLIENT_KEY` supply the client certificate and key for mTLS (mutual TLS) when Claude Code's OTLP exporter sends OpenTelemetry data over `http/protobuf` or `http/json`. A third variable, `CLAUDE_CODE_CLIENT_KEY_PASSPHRASE`, is optional. To trust the certificate authority (CA) of the collector on these HTTP protocols, set `NODE_EXTRA_CA_CERTS`. A signal exported over `grpc` uses different variables, except when it goes to the Enterprise Admin Console's collector.

```bash
export OTEL_EXPORTER_OTLP_PROTOCOL=http/protobuf
export CLAUDE_CODE_CLIENT_CERT=<path>
export CLAUDE_CODE_CLIENT_KEY=<path>
export NODE_EXTRA_CA_CERTS=<path>
```